The clinical-note-extract skill in Anthropic's anthropics/healthcare repository has a rule for conflicting candidates, such as a clinical note that gives two different FEV1 values. The first tiebreaker is the schema's `description` for the variable: if it says "post-bronchodilator," for example, that reading is emitted. Should the description not settle the choice, the skill emits the most recent or most specific candidate and adds a `flag` that notes the conflict and includes both spans, the verbatim passages from the note.